A warning dialog greets you the first time Claude Code launches interactively with `bypassPermissions` enabled, asking whether you take responsibility for actions performed without permission checks. Declining closes Claude Code. In non-interactive mode the dialog isn't displayed at all. Accepting means you won't be asked in later sessions, because Claude Code saves your answer to `~/.claude/settings.json`:

```json
"skipDangerousModePermissionPrompt": true
```